Control over which certificate authorities (CAs) a Claude Enterprise MCP tunnel lists is open to anyone holding a setup token that hasn't been revoked and hasn't expired. That person can add a CA or revoke one. Waiting has no benefit once setup passes, because the running install works without the token, so have it revoked right then. Revoking is an Owner's job, and the place to do it is **Setup tokens** on the tunnel's page.